A design director at a small agency keeps hearing that Claude Code is only for programmers, and she wants evidence of how people in other roles put it to use. The post to read is "How Anthropic teams use Claude Code" on the claude.com blog, at https://claude.com/blog/how-anthropic-teams-use-claude-code. It describes real workflows from Anthropic's engineering, product, design, and data teams, so her own discipline is covered.

Colleagues in other functions have deep-dive posts of their own. Legal is at https://claude.com/blog/how-anthropic-uses-claude-legal, marketing is at https://claude.com/blog/how-anthropic-uses-claude-marketing, and cybersecurity is at https://claude.com/blog/how-anthropic-uses-claude-cybersecurity. The main post is also one of the resources behind the Claude Code prompt library, a page of copy-paste prompts tagged by task and role, where she can find prompts to try afterward.